**Cleaning up dead code. Can I delete this from our Claude Opus 5.6 calls in Go without changing whether the model thinks?**

```go
adaptive := anthropic.ThinkingConfigAdaptiveParam{}
// inside anthropic.MessageNewParams:
Thinking: anthropic.ThinkingConfigParamUnion{OfAdaptive: &adaptive},
```

Yes. With the Anthropic Go SDK, sending the adaptive union and omitting `Thinking` are equivalent on Claude Opus 5.6, and also on Claude Opus 5, Claude Opus 5.5 and Claude Sonnet 5.6. Adaptive means Claude chooses when and how much to reason.

Two cases justify keeping it. If you want readable reasoning, the struct is where `Display: anthropic.ThinkingConfigAdaptiveDisplaySummarized` goes, since thinking text is omitted by default on these models. And if the same code also calls Opus 4.7 or Opus 4.8, removing the field there meant no thinking.